**Lessons and an April 1st creature in Claude Code**

Learning Claude Code's features from inside the tool became possible with release 2.1.90, which brought interactive lessons illustrated by animated demos under the command `/powerup`. One version earlier, in 2.1.89, the changelog marked April 1st with an invitation to "hatch a small creature that watches you code", and the command for that is `/buddy`.